**Briefing: signals, news and screening in OKX-Global-ATK-Simple**

**Subject.** OKX-Global-ATK-Simple is a plugin for Claude that includes the OKX connector. According to the plugin's listing, OKX ranks among the largest crypto exchanges.

**Access level.** The connector's access to OKX is read-only.

**Market screening.** Two kinds of screen are named. One looks for top movers in the crypto market. The other looks for anomalies in open interest, which the listing abbreviates as OI.

**Smart money.** The connector can track smart-money signals, and the listing identifies top traders as the origin of those signals.

**News and social posts.** Scanning covers news and X posts, and it comes with sentiment scoring.

**Calendar.** Users can view the macro economic calendar through the connector.

**How the pieces combine.** These capabilities belong to one connector, so a user can draw on them in sequence. Someone might begin by screening for top movers and OI anomalies, then check smart-money signals from top traders. The same person could next scan news and X posts with their sentiment scores and finish by viewing the macro economic calendar. Each step in that sequence is an act of screening, tracking, scanning or viewing, which fits within the read-only access that OKX-Global-ATK-Simple provides.